**We run on Claude Platform on AWS. How does the curl call for retrieving a Message Batch differ from the bearer-token one for api.anthropic.com?**

The host and the authentication both change. On Claude Platform on AWS the Retrieve a Message Batch request goes to a regional host and is signed with AWS SigV4 using your AWS credentials:

```bash
curl https://aws-external-anthropic.$AWS_REGION.api.aws/v1/messages/batches/$MESSAGE_BATCH_ID \
    -H 'anthropic-version: 2026-10-21' \
    --aws-sigv4 "aws:amz:$AWS_REGION:aws-external-anthropic" \
    --user "$AWS_ACCESS_KEY_ID:$AWS_SECRET_ACCESS_KEY" \
    -H "x-amz-security-token: $AWS_SESSION_TOKEN" \
    -H "anthropic-workspace-id: $ANTHROPIC_AWS_WORKSPACE_ID"
```

The region appears twice, in the hostname and in the `--aws-sigv4` string. Your access key ID and secret go in `--user`, the session token in `x-amz-security-token`, and the workspace ID in the `anthropic-workspace-id` header. The path, `/v1/messages/batches/{message_batch_id}`, matches the Claude API's.